**Three questions about starting a Managed Agents outcome without a rubric**

In Claude Managed Agents (beta), an outcome is a task sent as a `user.define_outcome` event. Its required `rubric` is the Markdown list of criteria that a separate grader scores each iteration of the agent's work against.

*Nobody on the team has written a rubric. Should the session just start with a `user.message`?*

Not when the session exists to produce one deliverable, such as a report, a dataset or a pull request. A missing rubric is a gap to fill, and it does not justify dropping the outcome. Draft one from the task description, with 5 to 10 concrete criteria spread over three areas: the artifact's format, the content it must contain, and the minimum quality you accept. Label the draft as a starter rubric so that its owner knows to tune it.

*We have last quarter's report, and everyone agreed it was right. Can it help?*

Yes. Give that known-good artifact to Claude, ask for an analysis of it, and convert the analysis into rubric criteria.

*What happens if the rubric and the task don't fit each other?*

The grader reports each verdict in the `result` field of a `span.outcome_evaluation_end` event. A `result` of `failed` means the rubric fundamentally doesn't match the task, and the session goes `idle`. The typical case is a contradiction between the two fields. A `description` that asks for an `.xlsx` workbook and a rubric that requires a CSV file as the only output cannot both be met. A rubric derived from an older artifact should therefore be read against the new `description` before the event is sent.